A smart-aquarium service lets an agent dose supplements through a function on the company's server. Its first handler ran the function as soon as the agent asked for it, without checking whether the call was cleared to go ahead.

Claude Managed Agents puts a permission field, `evaluated_permission`, on all three tool-call events. For a custom tool such as the dosing function, the event is `agent.custom_tool_use`, and the client reads the field to see whether to run the call and send back `user.custom_tool_result`. That check belongs before the dosing code.

The agent's other calls carry the field too. On `agent.tool_use` (built-in tools from `agent_toolset_20260401`) and `agent.mcp_tool_use` (MCP tools), its value is `allow`, `ask` or `deny`, usually accompanied by an `evaluation`. As `evaluation` isn't always present, the handler must tolerate its absence. A call that paused for approval is answered with `user.tool_confirmation`.